**Wrote a helper that takes field values and writes them into a PDF. How do I document it in my Agent Skill so Claude calls it properly?**

Give the script's name, a one-line purpose, and the exact command to run. A PDF form Skill documents its `fill_form.py` utility script like this:

````markdown
**fill_form.py**: Apply field values to PDF

```bash
python scripts/fill_form.py input.pdf fields.json output.pdf
```
````

The command spells out the script's path with forward slashes and shows its three arguments in order: `input.pdf`, `fields.json`, and `output.pdf`. Make clear in your instructions that the script is to be run, as opposed to read as reference. Claude can run it through bash without loading its contents into context, so only its output consumes tokens.